For weeks, an identity engineer at a federal science agency has traced placements by hand. He reads down the tenant's rules with a researcher's email domain and directory groups beside him and works out which rule wins. With two separate lists, one for sign-in and one for directory provisioning, he sometimes loses track.

**Preview routing**, on the Identity and access page of Claude for Government, does that reading for him. After he enters the researcher's email address, the result lists the routing rules in order and gives the outcome for each one. It covers the sign-in rules, which run each time a person signs in. When SCIM is connected, it also covers the provisioning rules, which run when the directory creates or updates someone. For a person with an existing account, the preview shows which rule matches, not whether they are moved or refused.